**Our endpoint sat disabled all weekend while Claude Managed Agents sessions kept running. Once I turn it back on, does the backlog come through?**

There is no backlog. Managed Agents webhooks (beta) deliver an event only to endpoints subscribed to its type at the moment the event is emitted, and anything emitted while your endpoint was disabled is not replayed when you re-enable it.

Late subscriptions follow the same rule. If no endpoint is subscribed to a type such as `vault_credential.refresh_failed` when the event fires, it is never delivered, and adding the subscription afterward does not backfill it. Subscribe to each event type before you need it, and fill the weekend's gap by listing or fetching the resources through the API.